**I added `/tmp/build` to `allowWrite` in Claude Code on WSL2 and still get `Read-only file system`. I figured the folder would get created on first write?**

On Linux and WSL2, that assumption doesn't hold. Each folder has to be created before you add it to `sandbox.filesystem.allowWrite`, the Bash sandbox setting that lists extra folders sandboxed commands may write to. Otherwise, writes there fail with exactly the error you're seeing. Create `/tmp/build` first, then list it in `~/.claude/settings.json`:

```json
{
  "sandbox": {
    "filesystem": {
      "allowWrite": ["/tmp/build"]
    }
  }
}
```

For any folder you add, make sure it's off your `$PATH` and away from shell startup files like `~/.bashrc`. A program written to such a place could later run outside the sandbox.